Users of a Claude-powered SQL helper paste queries wrapped in triple backticks. When the developer wraps those messages in triple backticks again for a review file, a message's own backtick line ends the block, and the rest of the case spills out as formatted text.

The Claude API skill's build-eval workflow (`/claude-api build-eval`) sets a rule for markdown review files of test inputs: the fence around a case must be longer than any run of backticks inside that case. A line of backticks in the text then cannot close the block. A message containing three in a row needs a fence of at least four:

`````markdown
````
Why is this slow?
```
SELECT * FROM orders;
```
````
`````

The length depends on each case's text. A message that holds four consecutive backticks needs a fence of five or more.